A law school clinic's finished setup can sit at `~/.claude/plugins/cache/claude-for-legal/legal-clinic/*/CLAUDE.md` while nothing populated is at `~/.claude/plugins/config/claude-for-legal/legal-clinic/CLAUDE.md`. Provided the cached file is populated and free of `[PLACEHOLDER]` markers, Claude is instructed to copy it over to the config location and to show the user what was migrated. This is the migration step of cold-start-interview, the setup skill of the legal-clinic plugin in Anthropic's claude-for-legal repository.